**A small drop in input tokens after a model switch**

If a web agent's toolset overhead falls from about 6,670 input tokens per request to about 6,610 after a model change, the agent has moved off the single model with the higher figure. Every other model that supports the browser use tool sits near 6,610 when `browser_toolset_20260801` is declared with its default members. The model at roughly 6,670 is Claude Sonnet 5.